Leila freelances on a web project with a PHP backend and a TypeScript frontend. Both `intelephense` and `typescript-language-server` are on her `PATH`, and she has neither matching plugin. Claude Code edited a PHP file and offered a plugin, then edited several TypeScript files and offered nothing. She suspects TypeScript support is broken.

Claude Code is behaving as designed. Its **LSP plugin recommendation** dialog, which proposes a code intelligence plugin that connects Claude Code to a language server, shows up no more than once in a session. The first matching file that Claude edits determines the offer, and here that was the PHP file.

Leila doesn't need to wait for another offer. She can install the TypeScript plugin at the Claude Code prompt and select **Install for you (user scope)**:

```
/plugin install typescript-lsp@claude-plugins-official
```